**Q: Which server does an Azure workload contact for its Entra token before calling Claude, and what do I ask it for? I was expecting a remote login URL.**

With a managed identity, the workload asks an endpoint local to its hosting platform. VMs and VM Scale Sets use the Azure Instance Metadata Service (IMDS). App Service, Functions and Container Apps use the service whose URL is in the `IDENTITY_ENDPOINT` environment variable.

On either endpoint, set the `resource` parameter to `api://<APP_ID>`. Here `<APP_ID>` is the client ID of the app registration in your Microsoft Entra tenant that represents the Claude API audience. The workload then exchanges the resulting Entra token at Anthropic's `POST /v1/oauth/token` for an access token, a process called Workload Identity Federation. AKS follows a different path, Entra Workload Identity.